Marco maintains a translation agent with two screens. A status line refreshes often and needs only a rough sense of how much room the conversation has left, while a diagnostics page should show token counts from the API. He assumed he needed two separate mechanisms.

One method in the TypeScript Agent SDK serves both. `getContextUsage()` accepts an optional `detail` argument that chooses how Claude Code counts each context category. `'full'`, the default, counts categories with token-counting API requests. `'summary'` relies on the last response's usage and local estimates, so its per-category numbers are approximate. The `detail` argument requires Agent SDK v0.3.257 or later, so Marco checks his installed version first.

```typescript
// q is the Query object that query() returned
const counted = await q.getContextUsage(); // default: 'full'
const estimated = await q.getContextUsage({ detail: "summary" });
```